An executor may already know a file's size when a download begins, but the start report cannot hold it. In the Claude API's browser use tool (`browser_toolset_20260801`), each download entry in `browser_state.state_changes` is restricted to the fields its type declares, and a start event declares just `download_id` and `url`. A byte count (a non-negative integer) and a saved location fit only a completion, while a browser-supplied reason fits only a failure. Any of these left out is absent from the text Claude reads. The fields are `size_bytes` and `path` on `download_completed`, and `error` on `download_failed`.